**Q: We've wired up plenty of MCP servers, so I'm curious about the output side. After a scan with the Black Duck Security Scanner plugin, in what form do the findings come back?**

They come back as MCP resources. The Claude marketplace listing for Black Duck Security Scanner states that "Results are exposed as MCP resources for detailed AI-driven analysis." The results in question are from the plugin's security vulnerability scans, which run through Black Duck Signal and can cover git changes, individual files or full projects. According to the listing, Black Duck MCP brings that analysis into Claude Desktop. Getting those results means that the scanned source content is first transmitted to Black Duck's remote analysis endpoint for processing.